**Reference Card: TryPick Methods for Streamed Events in the Claude API C# SDK**

**The type.** Looping over `client.Messages.CreateStreaming(parameters)` yields values of type `RawMessageStreamEvent`. One type covers every kind of event, so code finds out which kind it holds by calling a TryPick method. Such a method can be used as a condition, and it hands back the picked event through an `out` variable.

**The six names.** The SDK drops the `Message` and `Raw` prefixes when naming these methods:

- `TryPickStart`
- `TryPickDelta`
- `TryPickStop`
- `TryPickContentBlockStart`
- `TryPickContentBlockDelta`
- `TryPickContentBlockStop`

**The name to avoid.** `TryPickMessageStop` looks plausible but is not a member of `RawMessageStreamEvent`. The naming rule removes the word `Message`, which leaves `TryPickStop` as the method to call.

**Reaching the text.** Text takes two picks. The first, `TryPickContentBlockDelta`, is called on the event and selects a content block delta, an incremental piece of the reply's content. The second, `TryPickText`, is called on that delta's `Delta` property and selects the text part, whose string is in `Text`.

```csharp
await foreach (RawMessageStreamEvent streamEvent in client.Messages.CreateStreaming(parameters))
{
    if (streamEvent.TryPickContentBlockDelta(out var delta) &&
        delta.Delta.TryPickText(out var text))
    {
        Console.Write(text.Text);
    }
}
```

`Console.Write(text.Text)` prints each piece at the moment it arrives. Note that `TryPickDelta` and `TryPickContentBlockDelta` are separate methods on the list, and the text-printing code above calls the second one.